# Code review: a release-check skill for Claude Code

A teammate submitted this `SKILL.md`. It relies on injected commands, the `` !`<command>` `` placeholders that Claude Code runs and replaces with their output before Claude receives the skill.

```markdown
---
name: release-check
description: Check whether the repository is ready to release
allowed-tools: Bash(node *) Bash(git status *) Bash(cat *)
---

NODE=!`node --version`
Checklist: !`cat checklist.md`

Decide whether the repository is ready to release.
```

**Line `NODE=`.** This command never runs. The inline form counts only when `!` starts a line or directly follows whitespace. Here it follows `=`, so Claude sees the placeholder as literal text.

**Environment checks.** The release decision also needs `git status --short`. For multi-line commands, a fenced block opened with ` ```! ` replaces the inline form.

**Relative path.** Injected commands run in the session shell's current working directory, and that directory changes whenever Claude runs `cd`. `checklist.md` may therefore point somewhere different from one invocation to the next. A path that must stay stable should begin with `${CLAUDE_SKILL_DIR}` or `${CLAUDE_PROJECT_DIR}`.

**Reasoning depth.** The author wanted a more careful judgment. Placing the word `ultrathink` anywhere in the skill content requests deeper reasoning when the skill runs.

Revised version:

````markdown
---
name: release-check
description: Check whether the repository is ready to release
allowed-tools: Bash(node *) Bash(git status *) Bash(cat *)
---

## Environment
```!
node --version
git status --short
```

Checklist: !`cat ${CLAUDE_SKILL_DIR}/checklist.md`

Decide whether the repository is ready to release. ultrathink
````